# Review comments on an internal prompt caching wiki draft

These comments correct a team's draft about prompt caching on the Claude Messages API, the feature that reuses a prompt prefix marked with `cache_control`.

**Draft: "Cached prompts are saved to disk."** Please correct this. The KV (key-value) cache representations and the cryptographic hashes of cached content are held only in memory, with no storage at rest.

**Draft: "Entries vanish exactly at the TTL."** The lifetimes are minimums: 5 minutes for standard entries and 1 hour for extended ones. Removal afterward is prompt, but it isn't immediate.

**Draft: "Only explicit breakpoints qualify for ZDR."** Automatic caching is eligible for zero data retention too. State the conditions as well. The raw text of prompts and Claude's responses isn't stored by Anthropic unless a model has data retention requirements of its own that apply, or unless storage is needed for legal compliance or to combat misuse.

**Draft: "A company sending the same public document could hit our cache."** It can't. Keys are cryptographic hashes of the prompt through the cache control point, so a matching prompt is required, and even a matching prompt never crosses an organization boundary. Add that workspaces inside one organization are isolated from each other on some platforms.

**Draft: "Our dashboard charts `input_tokens` as total input."** That field omits everything before the last cache breakpoint. With a 200k-token document already cached and a 50-token question, it reads 50, while `cache_read_input_tokens` reads 200,000 and `cache_creation_input_tokens` reads 0. The dashboard should sum all three, which gives 200,050 here, so that cost and rate limit usage are understood correctly.